**The `traces` object of a Claude API telemetry destination**

A telemetry destination in the Claude API is an OTLP/HTTP endpoint that an organization registers to receive OpenTelemetry spans from its workspaces. The beta endpoint `POST /v1/organizations/telemetry_destinations` creates one and returns a `BetaTelemetryDestination` object. Inside that object, the `traces` field groups the four settings for the traces that the destination receives: `content_mode`, `enabled`, `endpoint_url` and `max_content_bytes`.

`content_mode` determines what the exported spans contain. It defaults to `metadata_only` when a destination is created.

`enabled` is a boolean that tells whether the destination receives traces. Turning it to false erases nothing, because the destination keeps its other settings.

`endpoint_url` inside `traces` is distinct from the top-level `endpoint_url` of the destination. The top-level value is a base URL. The nested value is the full URL that the API posts traces to, returned exactly as it was registered, or `null` if the destination doesn't have one. In the `null` case the API builds the target itself by appending `/v1/traces` to the base URL, so a destination registered at `https://gateway.example.com` receives traces at `https://gateway.example.com/v1/traces`.

`max_content_bytes` is an int32 that caps the bytes of content in one exported span. A value of `null` means that only the API's own maximum applies. Content that is longer than the cap isn't delivered in full: the API shortens it to this size before it delivers the span.

The last setting depends on the first. While `content_mode` is `metadata_only`, the destination stores its `max_content_bytes` value, but the cap has no effect. It starts to apply once `content_mode` is `content`.